A reboot does not wipe out work in progress: sessions, kernels and artifacts persist across it in Anthropic's Claude Science app. For reaching data, the app's agents have native connections to S3, GCS, GitHub and institutional literature access, and they can work on any local folder, including one with FASTQ files, AnnData objects or Seurat objects. Claude Science manages conda and pip environments on a per-specialist basis.